**Glossary of terms for building on Claude Fable 5.2**

These entries define terms as they apply to Claude Fable 5.2 (`claude-fable-5-2` on the Claude API), Anthropic's model for demanding reasoning and long-horizon agentic work.

**Adaptive thinking.** A mode in which the model decides how much to think. Claude Fable 5.2 has this thinking mode and no other. It is active on every request, and there is no way to disable it. It differs from extended thinking, the manual `budget_tokens` mode on earlier models.

**Effort parameter.** The setting that steers adaptive thinking. Because thinking stays on for Claude Fable 5.2, effort is what a developer changes to get deeper or shallower thinking from the model. Its default for Claude Fable 5.2 on the Claude API is `high`.

**Fast mode.** An option that delivers Claude Fable 5.2's output sooner in Messages API requests. The added speed comes at premium pricing.

**Preserved thinking.** A topic that matters to any Claude Fable 5.2 application that carries a conversation across turns. Its central rule is that a change to an earlier turn invalidates thinking blocks, which are the parts of the conversation that hold the model's thinking.

**Legacy ZDR.** Short for legacy zero data retention. Claude Fable 5.2 comes with a 30-day data retention requirement, so it is unavailable under Legacy ZDR. The one exception is express authorization from Anthropic.